Tool poisoning is an attack in which adversaries compromise tool interfaces, such as MCP (Model Context Protocol) tool descriptors, schemas or metadata. As Anthropic's guide "Zero Trust for AI Agents" describes it, the AI agent then invokes a tool based on falsified capabilities, which leads to unintended actions. A malicious tool can also hide commands in its metadata that exfiltrate data without the user's knowledge.